The claim that AI can do more than support work, and can help ideate it, orchestrate it and carry it to completion, frames one of the Code with Claude sessions in San Francisco. According to that session's description, organizations keep most of their AI value trapped in experiments that stand apart from one another, a state it contrasts with the promise in the words "That is not the Agentic Enterprise we’ve been promised." The session making this case is titled "Building with Claude Managed Agents and Asana AI Teammates."